On a laptop used to build a language-tutoring chatbot, a developer has had `ANTHROPIC_API_KEY` exported for months. Today she obtains an access token so that she can change the network ranges permitted for her Claude Console organization. She exports it as `ANTHROPIC_AUTH_TOKEN`, yet her Python script still authenticates with the old key.

This is how the SDK and the `ant` CLI choose a credential. They read a token from `ANTHROPIC_AUTH_TOKEN` or a key from `ANTHROPIC_API_KEY`, and when both are set they send the key. The choice matters for the Admin API's IP allowlist endpoints, which are in beta, because a Claude Console organization must use an access token to replace the list.

Unsetting the key makes the token take effect:

```bash
unset ANTHROPIC_API_KEY
```

The Python SDK call `client.beta.organization.ip_allowlist.update(...)` then sends the token.